**Q: Once a repo skill is discovered in Claude Managed Agents, what does the agent actually do with it?**

It follows a read-then-follow protocol. Discovery puts each skill's name, description and sandbox path into the system prompt. When a request matches a skill's description, the agent's model (for example `claude-sonnet-5-5`) opens that skill's `SKILL.md` with the built-in `read` tool, then follows the instructions, including any scripts or reference files that the skill ships.

Take the `cookbook-audit` skill in `anthropics/claude-cookbooks`. Asked for a notebook audit, a `claude-sonnet-5-5` agent reads `SKILL.md` first, then reads `style_guide.md` and runs `validate_notebook.py` as the skill directs. This applies to GitHub repositories mounted in Claude Managed Agents sessions (beta `managed-agents-2026-04-01`) on Anthropic-hosted `anthropic_cloud` environments only.